**How to Compose a Pulse with the business-pulse Skill**

These steps follow the instructions that the business-pulse skill, part of Anthropic's small-business plugin, gives Claude for writing a "pulse," a one-page snapshot of a small business built from its connected tools.

1. **Pull the data without asking.** Once the skill is invoked, run it. A question such as "should I check QuickBooks?" defeats its purpose.
2. **Read QuickBooks at the detail level.** Take expenses, margin and accounts payable (AP) aging buckets from the report rows or the detail call. The summary object is not to be trusted, and the plugin's `shared/quickbooks-report-traps.md` is the reference for this.
3. **Use the exact template.** The structure is in `reference/output_template.md`. Include a section only when real data exists for it, and drop the headers of connectors that were unavailable.
4. **Match depth to the request.** A casual "how are we doing" earns a fuller report, while "quick snapshot before a call" earns a tighter one.
5. **Put numbers first.** Write "USD 43k this month, ▲ 8% MoM" instead of "revenue is healthy," and leave the judgment to the owner. Names and dollar amounts take the place of adjectives.
6. **Attach a delta.** A delta is the change against the prior period, and each number carries one where available. Even the cash balance, an absolute snapshot, shows its week-over-week change. With no earlier period to compare, write "(no prior baseline)" and keep the field.
7. **Handle gaps plainly.** Mark a source that returned nothing "n/a" and never invent or estimate a figure. Connector errors go in the appendix so that the pulse opens with what was delivered. A section with nothing worth reporting says "No material changes."